**Order of results from List Telemetry Destination Workspaces (Claude API)**

*Question: Listing a telemetry destination's workspaces in the Claude API returns the oldest entry first, right?*

No, the order is the reverse. The List Telemetry Destination Workspaces endpoint returns the workspaces on a destination's workspace list with the newest entry first. It belongs to the Claude API's organization endpoints and is called with a `GET` request:

```
GET /v1/organizations/telemetry_destinations/{destination_id}/workspaces
```

Replace `{destination_id}` with the identifier of the telemetry destination whose workspace list you want to read. The path ends at `workspaces` and has no `{workspace_id}` segment. Code that expects the earliest entry at the top should account for the newest-first order.